**New to programmatic tool calling. I sent a running result for my slow tool and got "a `tool_result` for a call made by a program." How do I make this tool async?**

With programmatic tool calling, code that Claude wrote makes the tool call, and calls made by code can't be async. The Messages API returns this 400 error when such a call's result has `status: "running"`. For the call that already failed, send a final result in place of the running one.

For future calls, have Claude call the tool directly, because a direct call can be async. Either omit the tool's `allowed_callers` field or set it like this in the tool's definition:

```json
"allowed_callers": ["direct"]
```